Someone who expects ask-first behavior from Model Context Protocol (MCP) tools in Claude Managed Agents (beta) can be caught out after wrapping a server's tools as custom tools. The `always_ask` default belongs to the MCP toolset; custom tools start from `always_allow` instead. Each wrapped tool should therefore get an explicit policy in its declaration. The field that sets it is `PermissionPolicy` in Go and C#, `permissionPolicy` in PHP and Java, and `permission_policy` otherwise, as in Python.